**Q: Our bootstrap server is healthy again. We had switched Claude Desktop devices to a profile with `bootstrapEnabled` off. How do we undo that cleanly?**

Reverse the workaround in this order:

1. Set `bootstrapEnabled` back to `true` in the profile.
2. Remove the inference keys from the profile.
3. Have users restart Claude Desktop.
4. Revoke the temporary credential, if you created one for the outage profile.

If your organization uses the Enterprise Admin Console, have users save unsent messages outside the app before this restart, because they lose them when the app returns to the console. That restart can also delete the built-in browser's saved tabs, addresses, and website sign-ins.